**Watching stream events for billing failures on `/v1/messages`**

Once a streamed Claude API reply is under way, its HTTP status has been sent as `200`, so a billing failure after that point has to travel inside the stream. In Claude Platform OAuth linked billing (beta), code that streams from `/v1/messages` should therefore inspect `error` events in addition to catching the Anthropic SDK's `402` error class, which misses this case. An event whose `error.type` is `billing_error` and whose `error.details.error_code` is `linked_organization_billing_unavailable` signals that the reply billed to the customer was cut.